The tool search tool, which lets Claude discover and load tool definitions on demand, is available on the Claude API, Amazon Bedrock, Claude Platform on AWS, Claude Models on Google Cloud (Anthropic managed), Claude Models on Google Cloud (Google managed) and Microsoft Foundry. One condition applies to Amazon Bedrock (`bedrock-runtime`): there, tool search works through the InvokeModel API and not through the Converse API.